**Is there any record of chat sharing that I can pull as an admin of our Claude organization?**

On Claude Enterprise plans, yes. Admins can export audit logs, and those logs include chat sharing activity.

That export is separate from two other places where sharing shows up. Individual users can review their own shared chats in Settings > Privacy under Shared chats, which lists each chat with its date and who has access. Admins on Team and Enterprise plans decide what sharing is permitted in Organization settings > Data and privacy, in the Sharing section. For an exportable record of sharing activity on Enterprise, use the audit logs.